**What decides where a Messages API call lands?**

*Reviewing a colleague's integration for offering Enterprise Frontier Safeguards (EFS). Where do I look to see which workspace its Messages API calls use?*

Look at the credential, because a request goes through the workspace its credential acts on. What you inspect depends on the kind:

- **CLI sign-in:** the active CLI profile.
- **Workload Identity Federation token:** `workspace_id` in the token exchange, if the federation rule covers more than one workspace.
- **Credential for more than one workspace:** the `anthropic-workspace-id` header.
- **Developer API key for one workspace:** the key's scope.

Don't accept working responses as evidence in the review. A request that goes through the wrong workspace can succeed without EFS.